**Q: Two of my Ruby scripts call `feed_messages` on a Claude tool runner. One keeps the tool results in history and the other loses them. Why the difference?**

Look at where the call sits. In the Ruby SDK's beta tool runner, `feed_messages` inside an `each_message` or `each_streaming` block takes over message history: the runner skips appending that turn's assistant message and tool results, and supplying them becomes your job. Reassigning `runner.params[:messages]` inside those blocks has the same effect. Between `next_message` calls, `feed_messages` only injects a follow-up and takes over nothing.

```ruby
message = runner.next_message
runner.feed_messages({role: "user", content: "Also check Boston."})
runner.run_until_finished
```

The method takes a splat of messages, not an array.